From a Linux machine (x86-64 or Arm) or a Mac with Apple silicon, an operator can set up new environments for a self-hosted Claude Managed Agents server. The same command-line tool issues each environment's key, which workers, the programs that run an agent's shell and file tools, hold when they poll the server for work. Those are the platforms that the tool runs on, and its name is `cma-server-admin`, the admin CLI.